# Lab: bootstrap a pipeline identity from your own terminal

**Goal.** As an organization admin, use the Anthropic Terraform provider to create the identity that a pipeline will later use on the Claude API, and leave your terminal on its usual profile afterward.

**Background.** The provider's credential depends on the scope that the resources need and on who runs Terraform. Automation suits Workload Identity Federation, and a person at a terminal suits an `ant auth login` profile. This lab uses the second kind to set up the first. Federation requires a service account, a federation issuer, and a federation rule, and Terraform can create all three.

**Steps.**

1. Unset `ANTHROPIC_API_KEY` if your shell has it. Variables earlier in the lookup order win over a login.
2. Sign in at organization level:
   ```sh
   ant auth login --profile admin --scope org:admin
   ```
   The login makes `admin` the active profile, and the provider picks it up with nothing further to set.
3. In a configuration that declares the team's workspace, service account, issuer, and rule, run `terraform apply`. One apply at the terminal is all the bootstrap takes.
4. Restore your everyday profile:
   ```sh
   ant profile activate default
   ```

**Question.** Does this configuration need a second provider block with an alias?

**Answer.** Not as described. The default block, running under the active `admin` profile, handles these resources. You add an aliased block only if the configuration also manages Managed Agents resources in a workspace that already exists.